**`user_define_outcome.rubric`**

`items.initial_events.user_define_outcome.rubric` says how to grade the outcome that an agent is asked to produce. It is a read-only nested object in the `anthropic_beta_deployments` data source of the Anthropic Terraform provider. A rubric is either a file reference or text. The file form is `rubric.file.file_id`, a String with the ID of the rubric file, and the text form is `rubric.text.content`.

```text
items.initial_events.user_define_outcome.rubric.file.file_id  (String)
items.initial_events.user_define_outcome.rubric.text.content  (String)
```